Limit resets that remain unused on a Claude account should be used before a cancelled paid plan ends. Anthropic can't guarantee that they will be available if the subscriber resubscribes later. A cancelled Pro, Max, or Ultra plan stays usable until the end of the current billing period, which leaves that stretch of time to use them.